# Review comments on an overgrown CLAUDE.md

CLAUDE.md is the file of persistent context that Claude Code loads automatically in every session. The file in this pull request has reached 340 lines. An excerpt:

```markdown
Use pnpm, not npm.
Run tests before committing.
Keep your answers short.
Never edit .env.

## API reference
(180 lines of endpoint documentation)

## Release procedure
(40 lines of steps)

## Frontend directory guidelines
(60 lines)
```

**Length.** The rule of thumb is under 200 lines. A growing file should shed reference content into skills or be split into `.claude/rules/` files.

**pnpm and test lines.** Keep these. Conventions and build commands are things Claude should always know.

**API reference and release procedure.** Move both to skills, which load on demand. The endpoint documentation is needed only sometimes. The release steps are a workflow, and CLAUDE.md cannot trigger workflows, whereas a skill can be run with `/<name>`.

**Frontend guidelines.** These apply to one directory, so they belong in `.claude/rules/`. A rule with `paths` frontmatter loads only when Claude works with matching files, which saves context. CLAUDE.md covers the whole project and is the wrong scope for them.

**"Keep your answers short."** This describes the response, not the project, and someone may want it off again. An output style, which holds a role, tone, and response format and can be switched at any time, is the better home.

**"Never edit .env."** A "never do X" rule is fine here, but Claude follows CLAUDE.md and output styles as instructions, and neither is enforced. If this must hold every time, add a hook, which Claude Code runs when it reaches a lifecycle event.